A fitness-coaching startup deploys its workout planner twice, once on Amazon Bedrock (not the bedrock-runtime offering) and once on Microsoft Foundry hosted on Azure. The developer wants Claude to reason within a chosen token allowance in both places and has pencilled in Claude Sonnet 4.6.

Extended thinking, the setting that takes `budget_tokens`, has its narrowest support on exactly these two offerings. Each lists one model, Claude Haiku 4.5, as available through the Messages API. Claude Opus 4.5, Claude Opus 4.6, Claude Sonnet 4.6 and Claude Mythos Preview are not listed for the feature on either.

The planner therefore uses Claude Haiku 4.5 and sets `thinking` to `{"type": "enabled", "budget_tokens": 10000}`, with `max_tokens` above the budget, for instance 16000. Because extended thinking is a legacy feature, it is needed only to get thinking from a model that lacks adaptive thinking.